**I wrote the whole job into my agent's system prompt, then created a Claude Managed Agents session with just the agent and environment IDs. Why isn't it doing the job?**

The session hasn't received an event yet. In Claude Managed Agents (beta), a session acts as a state machine that tracks progress, while events drive the actual execution. Created without `initial_events`, it is registered but starts no work until you send a user event, such as a `user.message` containing the task. To skip that second request, put the first event in the create request's `initial_events` array. A non-empty list starts the agent loop in the same call and creates the session directly in the `running` status.